**A form-filling loop written for one action at a time**

A logistics company automates data entry into an old shipping portal by letting Claude operate the screen. Its agent loop, the code that runs the model's requested actions and returns results, takes one action from each response, performs it, and calls the API again. The developer wants to run this on Claude Sonnet 5.6.

Computer use on Claude Sonnet 5.6 goes through the `computer_toolset_20260801` toolset, and earlier tool versions get a 400 error. The move involves these changes:

1. Put `computer_toolset_20260801` in place of the earlier computer use tool.
2. Remove the beta header that belonged to the earlier tool.
3. Update the request and the agent loop.

The third step matters for this code. With the toolset, Claude Sonnet 5.6 can send several actions in one turn, so a loop that reads only one action per response has to be changed to handle more.